People who cannot write SQL or code can still analyze their data by asking for answers in everyday language, according to one listing in the Claude plugin marketplace. That listing compares the experience to "asking like you'd ask your colleague" and says users can connect to hundreds of data flows and dashboards. The product making this claim on claude.com is Coupler.io.